**Refusal fallback middleware passes settings through unadjusted**

The client-side refusal fallback middleware (beta, Claude SDKs) doesn't adapt a request's settings to the model that takes over after a refusal. An effort level or `speed` that the fallback model doesn't support produces that model's 400 error, so set suitable values on the fallback entry. One setting is converted: `thinking: {"type": "between_tools"}` is sent as `disabled`, unless the entry's own `thinking` applies. For streaming in TypeScript, C#, Java and Ruby, the only entry fields that apply are `model` and `speed`.